**Advisor pairing validation in Claude Code**

Pairing validation checks whether the advisor, the second model Claude consults in the deprecated advisor tool, may be used with the main model. It happens twice: Claude Code validates before sending a request, and the API validates again. Claude Code doesn't attach an advisor that ranks below the main model to that model's requests, and both the `/advisor` command output and a notification show this. It also leaves the advisor unattached when it doesn't recognize the main model or the advisor model.